The team behind a property management tool noticed that its maintenance agent called the work-order MCP server with a token belonging to one employee. They wanted the login service to deal with the agent as itself. The agent runs on self-hosted Claude Managed Agents.

Workload authorization grants, a beta feature of self-hosted Claude Managed Agents, work that way. The exchange has two parts. First, the self-hosted server signs a grant, which is a short-lived JSON Web Token (JWT) that identifies the agent and not a user. Second, the server trades that grant at the authorization server that protects the MCP server, and gets an OAuth access token for the agent.

Because the grant names the agent, the team has the authorization server allow that agent's ID for the work-order MCP server and the scope it needs. Each subagent that calls the MCP server needs its ID allowed as well.